Model support in the Message Batches API is complete: batch processing is available on every Claude model. The API handles large volumes of Messages requests asynchronously, and a request names its model as usual, for example `claude-haiku-5-5`, `claude-sonnet-5-6` or `claude-opus-5-5`. Individual features can still vary by model. With the extended output beta, a request for more than 128,000 output tokens fails on Claude Opus 5.6 and Claude Sonnet 5.6, even though both models can be batched.